`auto_raise.reverts_to` is a read-only attribute of the `anthropic_beta_spend_limit` resource in the Anthropic Terraform provider, which is in public beta. It sits inside `auto_raise`, the block describing an automatic raise on a Claude Enterprise member's per-user spend limit, and it states what happens when Anthropic reverts that raise. The attribute has two read-only nested variants. With `amount`, the revert restores the member's earlier per-user amount. With `inherited`, the revert removes this limit so that an inherited one applies again.